Who should receive the ticket? A developer at a construction conglomerate needs two credentials that span all subsidiaries, one for a tool that works with groups and one for a tool that reads activity records. She doesn't know where they are made or by whom.

The parent organization is enrolled in Centralized Management and includes a Claude Enterprise organization, so it can have Admin API keys that work across all of its organizations. These keys are created and deleted on the API keys page of admin.claude.com (https://admin.claude.com/api-keys), under **Identity and access**. The required role follows the scopes:

- A key with Compliance API scopes needs a parent organization owner.
- A key with group scopes only needs a parent organization owner or admin.

Her group tool's ticket can go to an admin. The activity tool's ticket has to go to an owner.